Three alerts wake an on-call engineer within half an hour, and the next morning her colleagues ask whether the night counts as one failure or three. Anthropic's "Ship Your First Managed Agent" workshop sample opens on the same puzzle, with slow inventory, slower checkout and a cart throwing errors. Its `postmortem-report` skill, which tells an agent how to write the postmortem PDF, makes the report answer the question in a table.

A page here means an alert sent to the on-call engineer. The required table of pages lists page id, service and root cause. The skill's grouping rule reads: "Pages that share a root cause are one incident; mark the others as symptoms." Reading such a table, her colleagues can see which alerts trace back to the same cause.